**`requestState` in a Claude file upload**

`requestState` is a string that a remote MCP server creates when it returns an upload request, and that Claude sends back unchanged on the second call. It lets the server match that call to the request it issued under the experimental File Uploads and Downloads extension (`io.modelcontextprotocol/files`). The server should tie it to the tool name, the arguments, each upload target, and the signed-in user's ID, and record that an upload request was issued. The access token stays out, since it can change between the two calls.